Lucía administers tooling for an architecture practice and wants to switch off an MCP tunnel over the summer break, then bring it back in September under the same address. She is looking at the archive call as a kind of pause button.

Archiving does not work that way. The Claude Admin API's beta Archive Tunnel endpoint, `POST /v1/organizations/tunnels/{tunnel_id}/archive`, performs an irreversible operation with three effects. Every certificate on the tunnel that is not yet archived gets archived in the same operation. The tunnel's hostname is retired and never allocated again. The tunnel token is invalidated.

For Lucía, the September address would be gone permanently, so she should archive only a tunnel that she is finished with. The endpoint is also deprecated in favor of `/v1/tunnels` on the Claude API and will be removed after a migration window.